**A Claude Code default that is set to change**

The startup search that `claude -p` and the Claude Code Python and TypeScript SDKs perform for local settings, MCPs and `CLAUDE.md` files is not meant to stay the default. According to the Claude Code team, it was an oversight in the SDK's original design. An unspecified future version will switch to the faster mode automatically. Until that happens, anyone who wants it has to pass `--bare` explicitly.